**My sender thread appends a fresh `user` message whenever a background job reports. Is that design OK for async tool calls?**

It can break a rule of async tools on Claude's Messages API: two results for the same call need a response from Claude between them. An async call is one you answer first with `status: "running"` and again later with the output. The API merges consecutive `user` messages, so appending a second one doesn't separate the two results.

Have the thread put outputs in a queue instead. If a result becomes ready while a request is in flight, keep it until that request's response arrives, and send it in the message after that response. If several late outputs of one call are queued by then, join them into one block.